When a Terraform apply fails and lists failed bucket checks for External Storage, the following apply replaces the storage. Those checks are the ones Anthropic runs on the bucket, held in the organization's own cloud account, during activation, which happens as part of a create. The Anthropic Terraform provider documents this behavior for `anthropic_beta_external_storage`.